To compare two tones of voice, a greeting-card copy generator runs some conversations with a more playful prompt. The developer worries that the experiment will clutter the agent's history and that results will be hard to match to the original configuration.

`agent_with_overrides` in Claude Managed Agents addresses both concerns. It replaces parts of an agent's configuration for a single session (Python):

```python
session = client.beta.sessions.create(
    agent={"type": "agent_with_overrides", "id": agent.id,
           "system": "Write playful, pun-heavy card verses."},
    environment_id=environment_id,
)
```

The override is session-local, so the agent resource is not modified and no new agent version appears. In the response, the `agent` object shows the configuration after overrides, here the playful prompt, while its `id` and `version` still identify the base agent. Logging those two values traces each test session back to its base. Omitting `version` in the request selects the latest one.